**Where to read the complete skill for frontend design**

A developer working to improve the front ends that Claude Opus 4.5 or Claude Opus 4.6 generates may want to consult a full skill definition as well as a system prompt snippet. One is published on GitHub in the repository `anthropics/claude-code`, under its `plugins/frontend-design` directory. The skill is named frontend-design, and its URL is:

```text
https://github.com/anthropics/claude-code/blob/main/plugins/frontend-design/skills/frontend-design/SKILL.md
```